**How Claude treats colleagues invited from another organization**

A colleague invited to a Claude artifact from another organization under the same parent organization (beta, Enterprise plans) has special sign-in requirements, but in every other way counts as someone invited from outside your organization. They count toward the limit of 50 people per artifact. Whatever access level you give them, they can duplicate most artifacts into their own organization. Removing their access later doesn't remove that copy.